**"Cases, transcripts" isn't showing our bucket for the EFS workspace. Test objects did arrive, though. Can I ignore it and ship?**

No. Contact your Anthropic account team before you send real traffic. For a workspace with the Enterprise Frontier Safeguards (EFS) beta on Claude Models on Google Cloud (Anthropic managed), **Cases, transcripts** under **Data retention** on the Claude Console's Workspaces page should show your bucket. The instruction to contact the team covers two situations: the item is missing altogether, or it shows anything other than your bucket. The test objects don't settle the question, because they are Sealed Safety Data and don't show that Transcripts or Safety Cases arrive.